**What comes back when deleting an RBAC group's Claude Code managed settings works? Empty body?**

There is a body. A successful `DELETE /v1/organizations/claude_code/managed_settings/rbac_groups/{rbac_group_id}` returns HTTP 200 with a `BetaDeletedClaudeCodeRBACGroupManagedSettings` object that has two fields. One is `rbac_group_id`, a string, and the other is `type`, whose value is always `claude_code_rbac_group_managed_settings_deleted`. A response looks like this:

```json
{
  "rbac_group_id": "rbac_group_012rppKaSVsmTo6NqRDXQXNF",
  "type": "claude_code_rbac_group_managed_settings_deleted"
}
```

The endpoint is part of the Claude Code Managed Settings API, which is in beta and restricted to Claude Enterprise organizations.